At a streaming music company, nobody creates Kubernetes Secrets by hand, because an automated tool syncs them into the cluster. When the credential connecting Claude to the catalog servers leaks, the engineer wonders whether a new Secret is needed and how running pods will pick up the new value.

A Helm install of a Claude Enterprise MCP tunnel has its own path when a secrets tool writes the connect token. Keep the existing Secret. Have the tool write the replacement token that an Owner created, and confirm that the Secret now holds it. The leaked token must never be written back.

The pods then need a restart. Change `tunnel.tokenVersion` in `values.yaml` to any new value and apply the change. Wait until no old pod remains and each new pod is Ready, which means connected to Anthropic.